Over the years, Hana's company has added its own fields and lookup tables to Mitratech TeamConnect. As its administrator, she wants to know whether a connection to Claude offers any tools that name such things.

The tool list of the Mitratech Legal plugin in the Claude marketplace includes ten that are worth her attention:

```
get_category_definition
get_custom_field_definitions
get_custom_fields
get_lookup_items
list_lookup_tables
get_project_field_catalog
list_project_types
list_object_types
get_rule
get_search_view
```

Their names refer to categories, custom fields, lookup tables and items, project fields and types, object types, rules and search views. Using them requires TeamConnect with the ARIES™ module and an MCP server set up by the ARIES administrator. According to the listing, Claude sees only what the signed-in user's TeamConnect permissions allow.